**`high`, `medium` and `xhigh` when migrating to Claude Fable 5.2**

`high` is the `effort` level to set first, and explicitly, when migrating to Claude Fable 5.2. It is also the model's default on the Claude API. The effort level governs how much the model thinks, how many tool calls it makes, how long a turn takes and how many tokens it uses. After running your evals at `high`, run them at `medium` and `xhigh` as well.